Combining a global systems integrator's scale with the product depth of an independent software vendor (ISV) is something few technology companies do, and it gives HCLTech "a rare advantage to securely engineer and deploy Agentic AI at scale." The partnership with Anthropic was said to strengthen that capability further. These claims, made in Anthropic's October 21, 2026 announcement, came from HCLTech's CEO and Managing Director, C Vijayakumar.